**Q: Batch-schedule a month of posts with Antwork in Claude: possible?**

Yes, that is the job of the `antwork-calendar` skill in the Antwork social-media plugin from the Claude marketplace. According to its description, it is for planning and batch-scheduling a content calendar through Antwork. It fills a week or a month with posts across accounts and spaces them at the workspace's preferred times. A request to lay out next month's posts over several accounts and schedule them in a batch is the kind of task `antwork-calendar` is described as handling.